**Questions and answers on time setup in Claude for Manufacturing**

These answers follow `time-config.md`, a reference file for the onboarding skill in the Claude for Manufacturing plugin.

*Can the plant's local timezone be assumed for every system?*
No. The skill tells Claude to suggest the local zone as the likely answer without taking it for granted, because historians and cloud systems frequently use UTC.

*Is a system's default timezone setting good evidence?*
It is not to be used for inferring a zone. The default shows where the account was created, and the data may have been recorded elsewhere.

*What is a "naive" timestamp?*
It is a bare local time. Until its zone is declared, it cannot be safely compared to anything. Opening one file and checking for an offset or zone suffix reveals whether a system's timestamps are naive. With a declared zone, a naive data source is workable; without one, it is a blocking gap.

*Does the production day begin at midnight?*
Often it begins when first shift starts. Among the shift and day questions, this answer has the greatest consequence, as it fixes the day to which every number is assigned.

*Which events can be used to check declared clocks against real data?*
The offset self-check needs one event logged in two systems. Suggested candidates are a work order completion in the ERP and the MES export, a downtime event in the maintenance record and the historian window, and a shipment in the ERP and the planning export.

*What if the two timestamps differ by minutes instead of hours?*
A machine or server clock is genuinely drifting. That is a real finding for the plant's IT.